# Code review: query parameters for a skill usage export

This Python snippet builds query parameters for the Claude API's beta endpoint `GET /v1/organizations/analytics/skills` (Claude Enterprise plan, `read:analytics` key).

```python
params = [
    ("date", "2026-03-10"),
    ("filter[]", "product:office"),
    ("filter[]", "share_status:shared"),
    ("filter[]", "skill_name:Quarterly-Report"),
    ("group_by[]", "rbac_group_id"),
    ("order", "desc"),
]
```

**Shape of the filters: fine.** Entries follow `dimension:value` and stay far below the 100-entry cap. Since the three name different dimensions, they combine with AND; repeating one dimension would mean OR.

**`product:office`: wrong value.** The product is `office_agent`. The others are `chat`, `claude_code`, `cowork` and `chat_cowork_unified`, the last accepted only where Chat and Cowork unified is available.

**`share_status:shared`: wrong value.** Choose `organization`, `private` or `public`.

**`skill_name`: fine.** Matching ignores case, so no normalization is needed. A later `user_id` filter would need the tagged `user_...` id from responses.

**`order=desc`: remove.** With no `order_by`, `order` applies to the default sort field, `skill_name`, so it would reverse the names and not rank by usage. Its default is `asc` there and `desc` when `order_by` names a metric. In this request it also returns 400, because `group_by[]` and a `product` filter are present.

**Summing the rows downstream: avoid.** Grouping by `rbac_group_id` credits a user to each group held at any time during the UTC day. Rows overlap, and their sum can exceed the organization's total.

```python
params = [
    ("date", "2026-03-10"),
    ("filter[]", "product:office_agent"),
    ("filter[]", "share_status:organization"),
    ("filter[]", "skill_name:Quarterly-Report"),
    ("group_by[]", "rbac_group_id"),
]
```